Duplicate is an option in the title menu of a Claude artifact, such as a custom tracker or planner that Claude built. It is the step to take before asking Claude for a big change. With two versions in hand, a person can compare them once the change is made, or go back if the new version isn't what they wanted.